**Wrap-up allowance by plan**

The Claude Code wrap-up allowance, which lets Claude Code briefly finish a step in progress after the five-hour session limit is reached, works differently on each individual plan. Pro gets it up to once per weekly usage period. Max can get it each time a five-hour session limit is reached, within the weekly limit. Verified Ultra accounts have no five-hour limit, so it doesn't apply to them; an Ultra account under a temporary limit gets it the same way as Max until that limit is removed. The feature is rolling out gradually.